Message threads are used by default by the Claude SDK tool runner wherever they are available. The tool runner is the beta SDK helper that executes Claude's tool calls and manages the conversation. One behavior to know: in the rare case that a response doesn't match its schema, some streams in a thread end with an API error. The runner can also be run without a thread.